**Writing a validator for thinking budgets: what are the bounds?**

*My Ruby wrapper around the Claude API lets callers pass a thinking budget, and I'd like to reject bad values before the call goes out. Which rules apply, and for which models?*

Manual extended thinking takes the form `thinking: { type: "enabled", budget_tokens: N }`, and it's meant for Claude models older than Opus 4.6 and Sonnet 4.6. Two rules constrain `N`: it must be at least 1024, and it must be strictly smaller than the request's `max_tokens`.

```ruby
def valid_budget?(budget_tokens, max_tokens)
  budget_tokens >= 1024 && budget_tokens < max_tokens
end
```

Check the model as well. `budget_tokens` is deprecated on Opus 4.6 and Sonnet 4.6, and returns a 400 on Fable / Mythos 5/5.1/5.2, Opus 4.7+ and Sonnet 5+. All of those should use adaptive thinking.